A retired music teacher uses Claude without paying, mostly on her phone and sometimes on a laptop. A friend with a paid subscription says Claude remembers things between conversations, and she asks whether that applies to her too.

It does. According to Anthropic's announcement of August 25, 2026, Claude's memory is on by default on Free, Pro, Max, and Ultra plans across web, desktop, and mobile. One part has the opposite default: saving sensitive topics, such as health or beliefs, is off unless she chooses to turn it on. Her phone needs one step. On iOS and Android, users should update to the latest version of the mobile app to get the most recent updates. She can check and control what Claude remembers in Settings > Memory.